Contractor laptops at Bogdan's company are locked down more tightly than the rest: the sandbox is on, and only managed hooks may run. He wonders whether signing contractors in to the organization, whose console settings are looser, will undo that.

It won't for switches of this kind. When a computer's Claude Code managed settings and the Enterprise Admin Console settings differ on a switch that only restricts, the stricter value applies while the developer is signed in. Examples are `permissions.disableBypassPermissionsMode`, `allowManagedHooksOnly`, and `sandbox.enabled`.

The rule works in both directions. A laptop that turns on `sandbox.enabled` keeps its sandbox under a looser console, and a console that sets `allowManagedHooksOnly` restricts a laptop whose managed settings don't.